**Event streams after a credential leak (self-hosted Claude Managed Agents)**

Event streams that a leaked key or worker token opened can stay open until you restart the servers, even once the credential has been revoked and replaced. Restarting has a cost: a restart erases a server that has no database. Streams that a single sign-on token opened behave differently, and each ends a minute after its token expires.